At a manufacturing company on Claude for Enterprise, network administrator Fatima learns that some developers sign in to Claude Code with accounts belonging to other organizations, such as a side business. In those sessions the company's central configuration is absent, and reminders in the team chat haven't changed the habit.

The absence is expected: server-managed settings, the policy an Owner publishes in claude.ai, are not delivered to accounts outside the managed organization. Fatima's tool for this problem is Tenant Restrictions, a form of access control enforced at the network level. It limits which organizations her users can reach with the credentials that the Claude Code client supplies.

Setup is described in the Claude Help Center article "Enforce network-level access control with Tenant Restrictions" at https://support.claude.com/en/articles/13198485-enforce-network-level-access-control-with-tenant-restrictions.